**Bypassing the proxy for an internal collector**

On a Claude apps gateway with `HTTPS_PROXY` set, telemetry bound for an internal collector travels through the proxy too. To make that traffic go direct, first confirm that the gateway has a route to the collector that doesn't need the proxy. Then exempt it by name: either the exact hostname, or a leading-dot domain like `.internal.example.com` to cover the names beneath it. An IP range in CIDR notation has no effect, and a dotless entry covers just that one name. The exemption goes in `NO_PROXY` and needs Claude Code v2.1.277 or later on the gateway server. Deployments using proxy-only egress should allow the collector in the proxy instead.